The privacy-legal cold-start interview, the setup skill of a plugin in the anthropics/claude-for-legal repository, has two paths. Quick setup takes 2 minutes and captures the user's role, which side of a data processing agreement (DPA) they sit on (processor, controller or both) and their primary jurisdictions, with sensible defaults everywhere else. Full setup takes 15 minutes and adds DPA playbook positions for the processor and controller sides, privacy impact assessment (PIA) template structure taken from a reference PIA, the full regulatory footprint and processing-activity seeds. The command `/cold-start-interview --full` upgrades a quick setup at any time.